**`BetaManagedAgentsCompactionLimitReachedErrorObject`**

`BetaManagedAgentsCompactionLimitReachedErrorObject` is one of the error variants that a `session.error` event can carry in the beta Managed Agents API on Amazon Bedrock. Compaction is the summarization of a session's context. This object says that the turn stopped because compaction happened the maximum number of times in a row while the model produced neither a message nor a tool call. It does not indicate a failed request.